Some deployments of a Claude Enterprise MCP tunnel can't reach `api.anthropic.com`, and others can't be handed a setup token, the credential for the option in which the tunnel stack's setup component creates and adds the certificate authority (CA). Either limit is a reason to create the CA yourself and have an Owner add it in claude.ai. The approach to pick in these cases is your own certificates.